Ines wrote a local helper program for her lab's sample database and launches it from Claude Code with `npx`. It connects, but the packaged instructions it should supply never appear, and it is slow to start.

Her program is a stdio Model Context Protocol (MCP) server, and the missing instructions are MCP skills. On the server's `/mcp` page in Claude Code, she finds no **Protocol** row. That symptom has two checks.

First, Ines confirms that the server supports MCP revision 2026-07-28 or later, over HTTP or stdio. Second, she looks at startup time. If a stdio server takes over 3 seconds to start, she should change its command from `npx` to the installed program, then select **Reconnect**. The startup check concerns stdio servers, while the revision check applies to both HTTP and stdio.